**Q: Someone told me self-hosting changes the zero data retention picture for memory in Claude Managed Agents. True, or a rumor?**

There is one narrow exception behind it. Memory stores, the beta feature that persists an agent's text documents across sessions, are not eligible for zero data retention (ZDR). The exception is self-hosted Managed Agents under Legacy ZDR, so both conditions have to apply: self-hosted, and Legacy ZDR.

Bear in mind how sessions themselves behave. A Managed Agents session is a stateful resource, and its transcript persists until you delete it. Ending the session does not count as deleting that transcript.